# Worked Example: Backing a Claude Code Skill Rule with a Hook

An insurer's repo keeps its endpoint files in `claims-api/routes/`. Its skill, a folder of instructions for Claude, lives at `.claude/skills/secure-api-review/SKILL.md` and opens with this frontmatter:

```markdown
---
name: secure-api-review
description: Apply the API security standard. Use whenever creating or
  modifying an external-facing endpoint, reviewing API code, or
  generating an OpenAPI spec.
---
```

The body lists four numbered rules covering authentication, input validation, audit and data classification. It also tells Claude to run `scripts/check-endpoints.sh` and include the output in its summary. Rule 4 says that fields tagged `pii` in the schema must never appear in logs or error messages.

A hook, which runs on each action that matches it, backs rule 4 with that same script. Register it in `.claude/settings.json`:

```json
{
  "hooks": {
    "PostToolUse": [
      {
        "matcher": "Edit|Write",
        "hooks": [
          { "type": "command",
            "command": "${CLAUDE_PROJECT_DIR}/.claude/hooks/api-policy.sh",
            "args": [] }
        ]
      }
    ]
  }
}
```

Because `args` is empty, Claude Code runs the script directly instead of through a shell. Save the following as `.claude/hooks/api-policy.sh` and make it executable with `chmod +x`:

```bash
#!/bin/bash
file=$(jq -er '.tool_input.file_path') || {
  echo "API policy hook: jq is missing or failed, so this edit was not checked." >&2
  exit 2
}
case "$file" in
  */claims-api/routes/*.py) ;;
  *) exit 0 ;;
esac
cd "${file%/claims-api/routes/*}" || exit 2
if ! found=$("$CLAUDE_PROJECT_DIR"/scripts/check-endpoints.sh "${file#"$PWD"/}"); then
  echo "secure-api-review rule 4: a pii field reaches a log or an error message." >&2
  echo "$found" >&2
  exit 2
fi
```

After each edit to an endpoint file, the hook calls `scripts/check-endpoints.sh`, which fails when a `pii`-tagged field from the OpenAPI schema reaches a log call or a raised error. The hook requires `jq`; when `jq` is missing or fails, Claude is told that the edit was not checked. The edit itself cannot be undone by a hook that runs afterward, so exit code 2 shows Claude the message and lets it fix the line.